`memory_store` resources are declared the same way for cloud and self-hosted Claude Managed Agents sessions: as entries in `resources` at session create, with at most 8 per session.

```python
resources=[{"type": "memory_store", "memory_store_id": ..., "access": ...}]
```

The environment type changes only who materializes the store. In a cloud environment, Anthropic mounts it as a live FUSE filesystem. In a self-hosted one, the Python, TypeScript or Go SDK worker (`EnvironmentWorker`) downloads a working copy and syncs it. Self-hosted memory stores are not available on Claude Platform on AWS or Claude Models on Google Cloud (Anthropic managed).